Halfway through a chat about chapter outlines, a freelance translator mentions to Claude that the deadline for her book project has moved to September. Later she realizes she never asked Claude to keep track of the change, and she wonders if the next conversation will have the new date.

With Claude's memory turned on, it will. As Anthropic announced on August 25, 2026, Claude adds topics to memory as the user chats, instead of summarizing conversations after they end. Memory is what Claude keeps about a user from one conversation to the next. A detail such as a moved project deadline is therefore known in the next conversation without the user having to say "remember this." If she wants Claude to stop adding things or to start over, she can pause memory or reset it at any time.